A staff engineer at a publishing company has written house conventions on commit messages, test naming and code comments. Developers paste them into Claude Code by hand when they remember, so results differ from one repository to the next.

The fitting control is a managed policy CLAUDE.md. An administrator deploys this file at the managed policy path, and it gives Claude behavioral guidance for the whole organization in Claude Code. No setting key is involved; the file itself is the mechanism.

Its nature decides what belongs in it. The file is guidance for Claude, and the Claude Code client doesn't enforce it as a rule. Style conventions suit it well. When the engineer also wants a particular command blocked, that need goes to a permission rule under `permissions.deny` in managed settings, which is the control for denying specific tools and commands.